**When the workload has to fetch its own identity token**

A developer who has federated workloads to the Claude API from AWS, Google Cloud or Kubernetes might expect to find a token waiting in a projected file or at a local metadata endpoint. Suppose that nothing is waiting there, and the code must first call the identity provider's token endpoint, receive a JSON Web Token (JWT), and supply it to the Anthropic SDK as the identity token. That extra request is what Workload Identity Federation requires when the provider is Okta.